Hannah is preparing a staff survey readout for a restaurant group's regional managers. She wants real comments in it because they make the themes concrete, and she had planned to go through the draft afterward deleting any names by hand.

When Claude Cowork analyzes employee survey responses, the privacy rule belongs explicitly in the prompt. One sentence does it:

```
Never attribute a quote to an individual.
```

That line tells Claude to leave names off quotes. In the recommended engagement survey prompt it comes last, after the request for a one-page People brief with the top three themes, two or three supporting quotes per theme and a draft 30-day action plan for each. Hannah keeps the quotes in her request and adds the sentence, so the rule is stated before Claude writes the brief.